Suppose you use Claude through another company and hold your own Enterprise Frontier Safeguards (EFS) bucket on Amazon S3. Before running the Terraform apply, hand that company three things: your AWS account's ID, the name of the bucket and its AWS region. Once the apply has finished, let the company know. Registration of the bucket belongs to the company, and so does the verification step that follows, which is pressing "Test setup" in the Claude Console.